**How to edit headers with srt's `filterRequest`**

Programs that embed the Anthropic Sandbox Runtime (srt) as a library can set `network.filterRequest`, a callback that allows or denies each request passing through srt's proxy. These steps cover its header features.

1. **Attach edits to an allow decision.** An allow may carry `removeHeaders` and `setHeaders`, plus an `onResponse` observer. A deny may pick its own status, and it uses 403 when none is chosen.

2. **Settle the options before starting.** The request-rewriting options are read when the proxy starts. Calling `updateConfig` later does not change them.

3. **Decide about plain HTTP.** A header set on a plain-HTTP request would travel in cleartext, so `network.allowPlaintextHeaderSet` is off by default. While it is off, an allow that carries `setHeaders` is refused with 403 and nothing is forwarded, for any request the proxy receives in cleartext. That includes one with an absolute `https://` URI. The callback's second argument reports `scheme: 'http'` for these requests. Removals always apply, and an allow without `setHeaders` is unaffected.

4. **Keep chosen response headers from the client.** Names in `network.stripResponseHeaders` are never passed back to the sandboxed client. Matching ignores case and folds `-`, `_` and `.`.

```json
{
  "network": {
    "stripResponseHeaders": ["set-cookie"]
  }
}
```

5. **Expect `TRACE` and `TRACK` to be refused.** Their response would echo a header the decision set back to the client. So while `filterRequest` is set, srt answers both with 405 before the callback is asked, on plain HTTP and inside a TLS-terminated tunnel, and records a violation. The HTTP parsers of Node and Bun 1.4 answer `TRACK` with 400 before the proxy sees it, and under Bun 1.3 the connection closes with no answer.